**Switching off background agents across an organization in Claude Code**

An administrator who wants `claude agents`, the `--bg` flag, the `/background` command, and the on-demand supervisor unavailable in Claude Code can remove all four with one Boolean. Agent view is on unless something turns it off, since the key starts unset. Any settings file accepts it, but enforcement for a whole organization comes from managed settings. The key is `disableAgentView`:

```json
{ "disableAgentView": true }
```